Priya maintains a large Python test suite and often leaves Claude Code working while she reviews pull requests in another window. Twice this week she returned to find Claude stalled, waiting for her approval.

A Claude Code hook, a shell command that runs at a set lifecycle point, can alert her. The `Notification` event with the matcher `permission_prompt` fires when Claude needs approval for a tool use or a sandboxed command's network request and the prompt has waited about six seconds. On macOS, she adds this to `~/.claude/settings.json`:

```json
{
  "hooks": {
    "Notification": [
      {
        "matcher": "permission_prompt",
        "hooks": [{ "type": "command", "command": "osascript -e 'display notification \"Claude Code needs your attention\" with title \"Claude Code\"'" }]
      }
    ]
  }
}
```

Timing in a terminal differs from timing in Claude Desktop, the VS Code extension, and other hosts that answer permission requests through the Agent SDK. In terminal sessions, the alert for a sandboxed command's network request needs Claude Code v2.1.246 or later.